**Admin here. Where's the workspace-level switch that makes Claude mention-only everywhere, DMs included?**

No such switch exists in Claude Tag. The setting you want, **How Claude participates**, lives on each Slack channel separately, and it has no workspace-wide or organization-wide version. To make Claude mention-only in many channels, select **Only when @-mentioned** in every one of them.

DMs are outside its reach, because the setting covers only the channel's messages. It also applies to the channel as a whole, so it's the wrong tool for one noisy thread. For that, ask Claude in the thread itself, for example `@Claude only respond when I @-mention you`.